**Across my three repos combined, about 20 outside people have opened PRs this year. That covers the community builder bar for the Claude for Open Source Program, doesn't it?**

Not as you've described it. Anthropic's community builders category asks that one of your repos has had 20 or more unique external contributors with merged pull requests in the last 12 months. The count applies to a single repo, so a total spread over three doesn't match the wording. It also counts contributors whose pull requests were merged, and opening one isn't enough. Each person counts once, since the contributors must be unique. If one repo reaches 20 on those terms, you're invited to apply for 6 months of free Claude Max 20x.